**I assumed "what to do with mismatched thinking blocks" is one batch-wide option in the Message Batches API. Where do I switch it on for the whole job?**

It lives on each item. Put the `block_binding` object inside that item's `params.thinking`:

```json
{
  "params": {
    "thinking": {
      "type": "adaptive",
      "block_binding": {
        "prefix_mismatch_behavior": "error"
      }
    }
  }
}
```

This fragment omits the item's other fields. `block_binding` holds `prefix_mismatch_behavior`, which decides what happens when a thinking block fails the prefix check, meaning the content before it differs from when Claude produced it. To cover the whole job, repeat the object in every item you build. With `"error"`, a failing item resolves as `errored`; an item without the setting never gets the 400 error. The setting is in beta under `anthropic-beta: thinking-binding-controls-2026-08-01`.